The supply-ordering tool at a physical therapy chain gives thin answers when staff ask how to split bulk purchases across locations. Its organization is HIPAA-enabled on Claude Platform, and the developer has avoided every reasoning option, unsure which ones are covered.

He can use thinking, which lets Claude work through a problem before it answers. Thinking on `/v1/messages` is HIPAA eligible. There is one exception: thinking titles, the beta option that shows a short status line while Claude thinks, aren't HIPAA eligible. A HIPAA-enabled organization that sends their beta header, `thinking-display-titles-2026-12-01`, gets a 400 error.

So he leaves that header out. If staff should see the reasoning, he can ask for a readable summary at the same cost, shown here as a Python SDK argument for Claude Opus 5.6 (`claude-opus-5-6`):

```python
thinking={"type": "adaptive", "display": "summarized"}
```